Claude Sonnet 5, 5.5 and 5.6, together with Claude Opus 4.8, 5 and 5.5 and Claude Haiku 5.5, make up a seven-model group that can have earlier conversation replaced by a summary when input tokens hit a trigger. That group is the complete threshold compaction list for Microsoft Foundry (hosted on Azure). The feature there has beta status and is used through the Messages API with a `compact_20260112` edit.